The gateway of Claude Platform on AWS mints a JWT by calling `sts:GetWebIdentityToken` on the server side, then forwards that token to Anthropic. The call depends on outbound web identity federation, an STS capability that every AWS account has disabled by default. As long as it stays off, each request returns `"Outbound web identity federation is disabled for your account"`. No setup error on the platform occurs more often than this one.